**Auditing an inherited Linked billing app without breaking it**

An engineer who inherits an OAuth app for Linked billing can learn most of its state by reading settings. Linked billing, in beta on Claude Platform, bills Claude API usage to customers' own Claude organizations, so careless edits can interrupt it.

Begin with the app's page in the Claude Console. A complete setup shows no warning that the app can't authenticate. **Client authentication** displays four things: the identity provider, its **Expected audience**, the operator service account, and the default workspace. **Permissions** displays `billing:attribution` turned on under **Billing**, and **Offline access** too if the app uses refresh tokens.

Next, inspect the federation rule of the operator service account, the account that bills linked customers. This rule is how the back end calls the Claude API, whereas client authentication vouches for requests to `auth.claude.com`. Finding two JWTs in the back end is therefore no sign of a mistake. When the rule's audience was left blank, it usually differs from the **Expected audience**, and both tokens are needed.

The rule's scope should still be the default, `workspace:developer`. Creating user profiles, checking whether customers are linked, and unlinking them all depend on it. The `org:admin` scope shouldn't be added, since it spans the entire Admin API.

Two items may look like clutter, and acting on either is irreversible. If **Permissions** lists the deprecated scope `org:billing_attribution`, removing it can't be undone. The default workspace must stay unarchived once a customer is linked, because archiving it permanently revokes every OAuth token that runs there.